**Q: How do I turn a Python function into something Claude can call through my MCP server?**

In version 2 of the MCP Python SDK, each tool is a Python function with `@mcp.tool()` on the line above it, where `mcp` is the server you created with `mcp = MCPServer("rooms")`. This is the top of a room search tool:

```python
@mcp.tool(annotations=ToolAnnotations(read_only_hint=True))
async def find_available_rooms(
    day: date, hour: int, people: int = 1
) -> dict[str, Any]:
    """Find rooms that are available for one hour and seat enough people."""
```

The docstring describes the tool, and `read_only_hint=True` marks it as only reading data. The rest of the function would call the booking API and return the available rooms. The code needs `from datetime import date`, `from typing import Any` and `from mcp.types import ToolAnnotations`.